**Choosing the remote folder in a link**

To direct a teammate to a specific project directory on a remote machine, a Claude Desktop link can include that folder along with the host. Three forms are valid: a path that starts with `/`, such as `/srv/payments`, a path that starts with `~/`, such as `~/project`, and `~` alone. A value like `project`, with neither prefix, doesn't fit those forms. The optional parameter that carries the folder is `ssh_folder`, part of a `claude://code/new` SSH link in Claude Desktop v2.110.0 or later.